**Cleaning up our Anthropic federation rule for Azure. Can I delete the `tid` claim match, or will exchanges break?**

Keep it, although it isn't what first ties the rule to your tenant. In Workload Identity Federation with Microsoft Entra ID, the federation issuer's URL, such as `https://login.microsoftonline.com/<TENANT_ID>/v2.0`, already pins the tenant. The `claims.tid` match is defense in depth: it protects against configuration drift if someone later edits the issuer record.

```json
"claims": {
  "oid": "9f8e7d6c-1a2b-3c4d-5e6f-...",
  "tid": "<TENANT_ID>"
}
```

`tid` doesn't single out a workload, since every identity in the tenant can request a token for the Claude API audience. Leave the `oid` match, the managed identity's full object ID, beside it.